An event loop over a Claude Managed Agents session can finish cleanly even though the turn isn't over, since the server may close a quiet stream without raising any error. Track whether the loop left through one of its own break conditions: session terminated, or idle with a stop reason other than `requires_action`. If it didn't, or if the stream threw, repeat the lossless reconnect steps of opening the stream, reading the history and deduplicating on event ID.